**Q: I figured I'd pass my question to Claude as one prompt string. What does the request object actually look like in TypeScript?**

The question goes inside a `messages` array. A basic request with the Claude API TypeScript SDK is an awaited call to `client.messages.create` that sets three fields:

```typescript
const response = await client.messages.create({
  model: "claude-opus-5-6",
  max_tokens: 16000,
  messages: [{ role: "user", content: "What is the capital of France?" }],
});
```

`model` names the model, here `"claude-opus-5-6"`. `max_tokens` takes a number such as `16000`. `messages` lists `{ role, content }` entries, and your question is the `content` of an entry whose `role` is `"user"`. The `client` variable is an instance created with `new Anthropic()`.